Some tool search mistakes stop a Claude API request before any processing happens. One is pointing to a tool that has no definition in the request, reported as "Tool reference 'unknown_tool' not found in available tools". The other is deferring the entire tool list, so that nothing loads into context up front:

```json
{
  "type": "error",
  "error": {
    "type": "invalid_request_error",
    "message": "At least one tool must have defer_loading=false. All tools cannot be deferred."
  }
}
```

Both come back with status 400 as an `invalid_request_error`.